The cutoff on a Claude API cost shortlist marks where levers stop being worth testing, and the review states where it falls. A lever lands below it in two cases: its savings ceiling (the most it could save) is a small fraction of the bill, or the savings would not repay the approved paid runs and effort needed for validation. Such a lever gets no eval cycle. On any given workload, most levers do not earn a place on the list.